Monday's task for a catering company's developer is to move the event-quoting agent from Claude Fable 5.1 to Claude Fable 5.2. His draft plan has one line: swap the model name and copy everything else over.

Two steps should come first. Step one is a comparison of effort, the level that sets how much Claude Fable 5.2 thinks, how many tool calls it makes, how long a turn takes and how many tokens it uses. He sets `effort` to `high` explicitly, then runs his evals at `medium` and `xhigh` as well.

Step two is reading. He goes through every system prompt, skill, agent file, memory file, note and piece of harness text being carried over, and removes or tests practices designed for earlier models, such as standing instructions to delegate or lines telling the model to think less. These edits belong in new conversations only.